**Questions about usage numbers in multiagent Claude Managed Agents sessions**

In a multiagent session, a primary thread and child threads can work at the same time. These questions come up when reading the usage of such a session.

*Two threads ran side by side for the same minute. Does the session record two minutes of activity?*
No. The `active_seconds` field in the `session.usage` event counts overlap between concurrent threads once. Runtime cost is priced on that figure.

*I subscribed to a child thread's stream and never saw `session.usage`. Is it missing?*
It was never going to arrive there. The event appears on the session stream and in the session's events list, while a child thread's own stream does not carry it.

*Can I get the totals without reading events at all?*
Yes. The session object has a `usage` field holding the same cumulative totals.

*Is there a way to see what a single thread consumed?*
Every thread has its own `usage`, with a per-thread `list_cost` and `active_seconds`.

*Can I add those thread costs to get the session's cost?*
The sum will not match. The session figure also includes session running time, and each figure is rounded independently of the others. Treat the session-level number as authoritative.

*My agents fetched many web pages, yet `web_fetch_requests` is 0. Why?*
That count, found under `server_tool_use`, is informational and currently always 0 because web fetch is not metered. The other count in `server_tool_use` is `web_search_requests`.